Anneke has finished the logic for a tide-table viewer for her sailing club: a TypeScript function that builds the server with its tool and its page. Nothing can reach it yet, because no web address leads to it.

An MCP App server (the backend of an interactive UI on the Model Context Protocol) can be exposed over HTTP with Express. With `createServer` as the function that returns her `McpServer`:

```typescript
import { originValidation } from "@modelcontextprotocol/express";
import { toNodeHandler } from "@modelcontextprotocol/node";
import { createMcpHandler } from "@modelcontextprotocol/server";
import cors from "cors";
import express from "express";

const expressApp = express();
expressApp.use(cors());
expressApp.use(originValidation(["localhost", "claude.ai"]));
expressApp.use(express.json());

const handler = toNodeHandler(createMcpHandler(createServer));
expressApp.all("/mcp", (req, res) => void handler(req, res, req.body));

expressApp.listen(3001);
```

Three middleware calls come first: `cors()`, `originValidation(...)` and `express.json()`. The `/mcp` route then passes the request, response and body to the handler made by `toNodeHandler`. Anneke's server listens on port 3001 and answers at `http://localhost:3001/mcp`.